Your Business Associate Agreement (BAA) doesn't extend to every workspace. On Claude Models on Google Cloud (Anthropic managed), the BAA gives no coverage to Enterprise Frontier Safeguards, a beta feature that is also not a HIPAA-eligible service. The practical rule follows directly: before sending a request that contains protected health information (PHI), make sure the target workspace doesn't have Enterprise Frontier Safeguards turned on, and don't send PHI to one that does.